The Equity Research Initiation Report Template, used by the initiating-coverage skill in Anthropic's anthropics/financial-services repository, gives Claude three style instructions for the detailed bullets on Page 1 of an initiation report. Claude is to lead with numbers and quantification where possible, to write "vs." rather than "versus", and to be specific and concrete. These instructions are written into the template's format for the text that follows each bullet's bold topic header.